Thinking support varies widely across Claude models: Claude Haiku 4.5 rejects the `thinking` type `"adaptive"`, while Claude Opus 5.6 rejects `"enabled"` and `"disabled"`. Instead of hard-coding such differences, a program can query the Models API and inspect `capabilities.thinking.types`. Evaluate every key separately rather than inferring one from another. Keep handling errors afterwards, because a Messages API request using a supported type may still fail on other grounds, such as the effort level it sets.